**After years of patches, our Claude agent trims tool results, re-renders the prompt and strips reminders, all before one call. Is that unusual, and how do I split up the work?**

It is the usual case in a harness that grew over time. On Claude API models with preserved thinking, such as Claude Mythos 5.1, any of those edits invalidates the thinking blocks that follow it.

When causes stack on one request, plan by attribution line instead of by pattern. Run `prefix_diff.py` on each conversation's first-break pair, meaning the two requests between which reasoning was first invalidated. Each line that the script prints is an attribution line naming a single edit. Rank those lines, then fix each one as its own diff.